**Do MCP SDKs have to remove `await`-style elicitation?**

*I maintain an MCP SDK, and I understood that SEP-2322 bans awaiting an elicitation inside a tool. Do I need to delete that code path?*

You don't. SEP-2322, the Model Context Protocol's Multi Round-Trip Requests proposal (created 2026-02-03), says SDKs MAY continue to support in-line elicitation, where a tool awaits the client's answer mid-call, for existing tools and for backwards compatibility. The condition is labeling: SDKs SHOULD mark the pattern as legacy/deprecated. Your SDK also needs to support the newer style, in which tool code cannot assume that the same process handles both tool calls. Because the SEP records the design as accepted and omits later protocol changes, confirm the requirements against the current MCP specification and its changelog.